Yuki, an IT administrator, found a handy filtering script on a forum. It includes a debug mode that dumps every incoming request to a file.

Before installing it as the request hook on Claude Code's self-hosted Agent Proxy, she needs to consider what a hook can reach. The hook is the executable named `request` that runs before Anthropic checks a request. It sees each session's `Authorization` header with its real value, along with request bodies. It runs as the proxy's account and can read the proxy's own files, its key included.

For that reason, only a trusted hook should be installed, and it must not log or store any of this material. Yuki reads the whole script, removes the debug dump, and installs it only after she is satisfied with what every line does.